A wedding caterer named Luis receives a proposal as a Google Doc from a supplier he has never worked with. He wants Claude to tidy it up, but he has heard that documents can carry invisible commands for AI tools.

That risk is called prompt injection: instructions written into a file by someone else, sometimes hidden in white text or tiny fonts. Claude for Google Workspace, the beta sidebar for Docs, Sheets, and Slides on Pro, Max, Ultra, Team, and Enterprise plans, treats document content as data rather than commands. It labels hidden text it finds, and it is designed not to follow a document's instruction to share the file, fetch a link, or contact anyone. Luis should still review Claude's proposed actions before approving them, especially because this file came from outside his organization.